**Do I have to instrument `server.py` to trace my hosted Claude Agent SDK agent?**

I was about to wrap every tool call in manual tracing code so that we can see what the agent does in production. Is there an easier route?

**Answer:** You can skip the manual work. As the Claude Cookbook recipe "Hosting your agent" explains, the Claude Agent SDK emits OpenTelemetry spans for every turn and every tool call. Two environment variables point it at your collector, and `server.py` stays untouched:

```bash
OTEL_EXPORTER_OTLP_ENDPOINT=http://your-collector:4317
OTEL_SERVICE_NAME=research-agent
```

Replace the endpoint with your own collector's address; `research-agent` is the service name in the recipe's example. Set the variables wherever your tier defines the container's environment: `docker-compose.yml` for Docker, `modal_app.py` for Modal, or your Kubernetes Deployment.